**Answering Claude Code permission prompts automatically**

A script that approves or rejects tool permission requests in Claude Code, so that the user doesn't have to, must give its verdict as JSON. Exiting with code 2 won't count, because Claude Code doesn't interpret that exit code as a verdict for this kind of hook. The script returns an object named `decision`, alongside any of the JSON output fields shared by all hooks. The hook event that supports this, firing just before Claude Code would ask for permission, is `PermissionRequest`.